An advisor reading a prep doc should be able to tell an empty system from a delayed one. A "— pending" marker promises data later, and a question about candidates signals that a different person turned up, so neither fits a search that completed with no records for the household. Anthropic's Claude for Financial Advisors plugin handles this in its `/pre-meeting` skill with the line "Nothing found in [system] for [household] — searched [what the read reports it searched]". That wording is used whenever a `source-extract` subagent, which reads one connected system, comes back with `NOTHING FOUND`.